`always_allow` is the default permission policy of the pre-built `agent_toolset_20260401` toolset in Claude Managed Agents (beta). It applies unless you configure a policy yourself. The agent response shows it under the toolset's `default_config`, inside the `tools` list:

```json
{
  "type": "agent_toolset_20260401",
  "default_config": {
    "permission_policy": { "type": "always_allow" }
  }
}
```